Gradual drift in an AI agent's behavior might indicate a slow poisoning attack, but agent behavior also evolves for legitimate reasons. One set of controls covers both cases: update the baseline of normal behavior when the change is legitimate, detect the gradual drift, and alert on slow divergence as well as sudden anomalies. Anthropic's Zero Trust for AI agents guide lists these steps as the Advanced tier of baseline establishment, above Foundation and Enterprise.